Fallback credit is redeemed automatically by the client-side fallback middleware, the beta Claude SDK feature that retries a refused request on another model. The effect shows up in billing for cached conversations. When the middleware resends such a conversation to a fallback model, it isn't billed as a second cache write, and the developer writes no code to claim the credit.